Treating blank thinking text as a malfunction would reject valid Claude Messages API streams. A thinking block with text may begin with blank fragments. A block that holds reasoning streams at least one blank fragment ahead of its signature whenever the thinking display setting is `"omitted"` or `"updates"` (beta). On the wire, such a fragment is a `thinking_delta` with an empty `thinking` string.